# Test plan: five cases for a Flask route that receives Managed Agents webhooks

The route below uses the Anthropic Python SDK to accept webhooks, which are signed POST notifications from Claude Managed Agents. `seen_event_ids`, `notify_user` and `alert_oncall` belong to the application.

```python
@app.route("/webhook", methods=["POST"])
def webhook():
    try:
        event = client.beta.webhooks.unwrap(
            request.get_data(as_text=True),
            headers=dict(request.headers),
        )
    except Exception:
        return "invalid signature", 400

    if event.id in seen_event_ids:
        return "", 204
    seen_event_ids.add(event.id)

    data = event.data
    match data.type:
        case "session.status_idled":
            notify_user(client.beta.sessions.retrieve(data.session_id))
        case "vault_credential.refresh_failed":
            alert_oncall(data.vault_credential_id)

    return "", 204
```

Its order is verify, dedupe, dispatch, acknowledge, and the cases follow that order.

1. **Altered body.** Send a delivery whose JSON was parsed and serialized again. Expect 400, because different bytes break the signature. This case catches anyone who swaps `request.get_data(as_text=True)` for Flask's `.get_json()`; Express's `.json()` causes the same damage.
2. **Wrong header scheme.** Send a request that has only `X-Webhook-Signature`. Expect 400. Real deliveries carry `webhook-id`, `webhook-timestamp` and `webhook-signature`, and the route forwards them to `unwrap()` untouched.
3. **Repeat.** Deliver one event twice. Expect 204 both times and a single side effect. A retry keeps the same `event.id`, because the ID is assigned per event and not per delivery.
4. **Idle session.** Deliver `session.status_idled`. Expect a session lookup with the value of `data.session_id`.
5. **Failed refresh.** Deliver `vault_credential.refresh_failed`. Expect the on-call alert to receive `data.vault_credential_id`. Cases 4 and 5 together confirm that each branch reads the ID field that matches its event type.